Temu and Cerebral are both excluded from the seeds, or starter companies, in the S&P Global funding-digest skill's sector seed reference. Temu is kept off the E-Commerce / Marketplace list because PDD Holdings is a massive public conglomerate whose funding activity is captured via equity markets, not venture rounds. Cerebral is kept off the Digital Health list: the file says it is still operating but has faced significant regulatory issues, and allows it only if the user specifically requests it.